# Code review: a cost function for web fetch responses

A teammate submitted this Python helper to total the server tool fees for a Claude API response. It receives the response's `usage` object as a dictionary.

```python
def tool_fees(usage):
    tools = usage.get("server_tool_use", {})
    calls = tools.get("web_search_requests", 0) + tools.get("web_fetch_requests", 0)
    return calls * 10 / 1000
```

**Comment 1: the field names are right.** The API reports both tools under `usage.server_tool_use`, next to the token counts, using `web_search_requests` for web search and `web_fetch_requests` for web fetch.

**Comment 2: fetches should not be priced per call.** The rate of $10 USD per 1,000 belongs to web search. Web fetch is offered on the Claude API at no additional cost, so the fetch count contributes nothing to this total:

```python
def tool_fees(usage):
    tools = usage.get("server_tool_use", {})
    return tools.get("web_search_requests", 0) * 10 / 1000
```

**Comment 3: the cost of a fetch is in the tokens.** Fetched content joins the conversation context and is charged at standard token prices. A response with one fetch can look like this:

```json
{
  "usage": {
    "input_tokens": 25039,
    "output_tokens": 931,
    "cache_read_input_tokens": 0,
    "cache_creation_input_tokens": 0,
    "server_tool_use": {
      "web_fetch_requests": 1
    }
  }
}
```

Roughly 25,000 tokens is typical of a 100 kB documentation page. An average 10 kB webpage is nearer 2,500 tokens, and a 500 kB research paper PDF is about 125,000.

**Comment 4: cap the fetch size.** A reporting function only measures spending after it happens. To guard against accidentally pulling in a huge document, set `max_content_tokens` on the web fetch tool to a limit that suits the use case and budget.